Adaptive thinking on Claude Sonnet 5.5 works together with tools in a single `client.messages.create` call in the Anthropic Python SDK, and it needs no beta header. The `thinking` parameter turns it on, and `output_config` sets how hard the model thinks. Thinking tokens count toward `max_tokens`, so the Claude Cookbook's multiple-tool example leaves headroom with 16000. On this model `display` defaults to `"omitted"`, which returns thinking blocks with empty text, so the example asks for `"summarized"`.

```python
response = client.messages.create(
    model="claude-sonnet-5-5",
    max_tokens=16000,
    thinking={"type": "adaptive", "display": "summarized"},
    output_config={"effort": "xhigh"},
    tools=tools,  # list of tool definitions
    messages=[...],
)
```